An inventory system for warehouses asks customers to choose a region in Claude before its connector connects. The developer now wants first-time users to register with their Claude accounts at that moment, and checks whether the current setup qualifies.

It doesn't yet. Sign-up with Claude from a connector, a beta capability, requires that Claude show no form before the connector connects. A region picker counts as such a form, and so does a field for a server URL. The picker has to go.

Two more conditions apply to the connector itself. It must be a remote connector, and its listing must have **Authentication requirement** set to **Always required**. The developer should confirm that value on the listing and remove the region step before building the sign-up flow.